**When to request the media stream in a Zoom Video SDK web app**

The right moment to obtain the media stream comes once joining the session has finished, and not earlier. The Zoom plugin in the anthropics/knowledge-work-plugins repository states this as the "Stream timing" rule of its session join pattern for the Zoom Video SDK on the web: "ONLY call `getMediaStream()` after `join()` completes". In code, the join is awaited, and the next line is the call to `client.getMediaStream()`.

```javascript
await client.join('topic', 'JWT', 'User');
stream = client.getMediaStream();
```